The operator of a recipe-planning app has a self-hosted Claude Managed Agents server running and wants its agents to look up seasonal produce online. He needs to know which switch to flip and what to check beforehand.

The feature is web tools, meaning `web_search` and `web_fetch`, and both start out off on a self-hosted server. First, he checks that his inference provider supports the web tools that he needs, since the provider is what runs them. If a model gateway is in use, its owner should also confirm that it forwards both tool definitions unchanged. Then he edits the YAML settings file, nesting `enabled: true` under `web_tools`:

```yaml
web_tools:
  enabled: true
```

The last step is to apply the change to the server.